**Is there a Claude plugin for influencer marketing or affiliate work?**

Yes. The Claude marketplace lists a plugin called Hermoso Creators & Affiliates at claude.com/marketplace/plugins/hermoso-creator-campaigns. Its listing names three areas of work: influencer marketing, UGC (user-generated content) campaigns and affiliate programs. Under that heading, the listing describes creator campaigns that pay creators for posts, affiliate programs that pay commission on sales, and a way to find creators who post about a brand's niche. The marketplace page has an "Add to Claude" button for adding the plugin.